**Q: So I saved my new command file, opened Claude Code, typed `/help`, and it just isn't there. What did I miss?**

For a slash command missing from `/help`, the plugin-dev command-development testing guide (anthropics/claude-plugins-official) lists four steps. Replace `my-command.md` with your own file name.

```bash
# Check file location
ls -la .claude/commands/my-command.md

# Check permissions
chmod 644 .claude/commands/my-command.md

# Check syntax
head -n 20 .claude/commands/my-command.md

# Restart Claude Code
claude --debug
```

The `ls -la` call confirms that the file is where you expect it, and `chmod 644` fixes its permissions. Printing the first 20 lines lets you inspect the syntax at the top of the file. The final step restarts Claude Code with `claude --debug`.